**Remembering which sites got a yes**

Over a few weeks of grant research, Samuel, who writes applications for a community theater, approved many foundation websites when Claude asked to act on them. Claude now goes straight to work on some of them, and he can't recall which ones he allowed. He has started a handwritten list.

The list isn't needed, because the built-in browser in Claude Desktop, the panel where Claude browses beside his conversation, lets him review those sites directly. Samuel opens the browser panel's **⋮** menu and selects **Manage allowed sites**.

The behavior he noticed matches the Manual permission setting in the message box. In Manual, Claude asks before acting on a site for the first time, unless he has already allowed that site.